Where her vocabulary flashcards normally sit on the home screen, nursing student Grace sees only the words "Couldn't load widget." She is about to drag the thing off the screen and start from nothing.

There are two simpler moves. The flashcards are a home screen widget that Claude made in Claude for Android, where widgets are in beta on the Pro, Max, and Ultra plans. For the "Couldn't load widget" notice, Grace can tap it, or ask Claude to fix it. She can ask in the chat where she made the widget, or type in the Tell Claude what to change box on the widget's page, which also opens from Artifacts in the Claude app. When a widget can't load, she may see a "Fix with Claude" option as well.